**My worker is done, so the call is no longer running, correct?**

*Also, does `@beta_async_tool` in Python make something an async call?*

No on both counts. In async tools on the Claude Messages API, an async call is a tool call whose first result, the one in the `user` message right after it, has `status: "running"`. Python's `@beta_async_tool` and `AsyncAnthropic` concern async functions in your code and are unrelated.

The call counts as running until its final result, a `tool_result` without `status: "running"`, is in `messages`. A finished background job changes nothing until you add that block, since the API reads the state only from the conversation. Keep your loop alive if Claude ends its turn while a call is running, then wait for the result and send it. Claude Opus 4.8 and newer models support the feature.